**Tracked changes come up only occasionally in my DOCX Agent Skill, but the instructions for them are long. Inline or separate file?**

Use a separate file, linked under a label that states when it applies. Agent Skills call this the "conditional details" pattern: the basics stay visible in `SKILL.md`, the Skill's main instruction file, and advanced topics sit behind links.

```markdown
# DOCX Processing

## Creating documents

Use docx-js for new documents. See [DOCX-JS.md](DOCX-JS.md).

## Editing documents

For simple edits, modify the XML directly.

**For tracked changes**: See [REDLINING.md](REDLINING.md)
**For OOXML details**: See [OOXML.md](OOXML.md)
```

Here the instruction for simple edits is inline, so it is available as soon as `SKILL.md` loads. Claude reads `REDLINING.md` or `OOXML.md` only when the user needs tracked changes or OOXML details.